**Q: I want to strip every beta header from our Claude API client. We use the advisor tool and connect to MCP servers. Is that safe?**

No, those are the two Anthropic server tools (tools that run on Anthropic's infrastructure) that still require one. The advisor tool, type `advisor_20260301`, needs `advisor-tool-2026-03-01`. The MCP connector, type `mcp_toolset`, needs one of three values, whichever your platform accepts: `mcp-client-2026-11-21`, `mcp-client-2026-09-15` or `mcp-client-2025-11-20`.

For the MCP connector, the header does a second job. Most Anthropic tool types end in a date that identifies the version, but `mcp_toolset` has no date. Its version is carried in the `anthropic-beta` header, so that header is where you state which connector version you're using. Keep both headers in place.